# Roles and seat tiers in a Claude for Government organization

Every member of a Claude for Government organization carries two separate attributes. The role answers the question of what the person can manage. The seat tier answers a different question: which models the person can use, and how much. The two do not overlap on model access, which comes from the seat tier alone, so a member's rank in the organization has no bearing on the models they see.

An organization has three roles: User, Owner, and Primary Owner. They are assigned from the **Role** dropdown on the **Users** page of the organization's admin view in the web portal. Each organization should have at least two Primary Owners, so that one of them is always able to promote a replacement. Tenant administrator is not one of these three roles. It is a separate position that manages the tenant, meaning the agency's whole deployment with all of its organizations.

Seat tiers have a page of their own. **Tiers** shows the seat tiers available to the organization, and the tenant can permit the organization to create tiers itself.

Both attributes can also follow the agency's directory. When directory sync (SCIM provisioning) is connected, **People** in the admin view gains an entry called **Group mappings**. There, a directory group is mapped to a seat tier or a role, and the provisioned members then show the mapped values on **Users**. For roles, the first mapping should take a group containing all of the Owners and nobody else, and map it to Owner. Where directory groups set roles or tiers, later changes are made to the group in the identity provider.